An invalid, expired or revoked access token produces a 401 error on the Claude Compliance API even though the request carried no API key. In that situation the token is what failed, so checking a Compliance Access Key or Admin API key does not address the error. The request that can authenticate with an access token in place of a key is a flagged message read on the Safety Cases API.